**Q: I can open our Design System artifact through its public link, so why won't `/design-sync` update it?**

Being able to view it isn't enough, and the public link is itself a blocker. For Claude Code's `/design-sync` to publish React components to an existing Design System artifact on claude.ai, two things must be true: you own the artifact or are one of its editors, and the artifact has no public link.

The artifact's owner can resolve both, by making you an editor and by removing the public link. After the owner makes those changes, start a new session in the repository and run `/design-sync` again.